Henrik, a technical writer editing a documentation site in the Code tab of Claude Desktop, prefers to check pages by himself. He has been adding "please don't open the site" to his prompts so that Claude stops clicking through pages after an edit.

There is a setting for this: **Let Claude use the built-in browser**. The built-in browser is the Browser pane, where Claude can open a dev server to verify its changes by taking screenshots, inspecting the DOM, clicking elements and filling forms.

Henrik goes to **Settings > Code** or **Settings > Claude Code** and turns **Let Claude use the built-in browser** off. When he later wants Claude to use the Browser again, say for a tricky navigation fix, he turns it back on in the same place.